**Beginner question: when Claude decides to click a button on a site, who actually does the clicking, and does Anthropic keep a copy of the page?**

Your application does the clicking. Claude's browser use tool is a client-side tool, meaning that Claude asks for an action such as `navigate`, `read_page`, or `left_click`, and your code carries it out with your own browser automation. Anthropic does not run the browser actions.

Anthropic also does not retain page content beyond standard API handling. Whatever you send back, such as screenshots, page text, or tab state, becomes part of your API request content. It follows the standard retention policy, or your zero data retention (ZDR) arrangement if you have one; ZDR restrictions apply to Covered Models.